# What passes through a Claude apps gateway, and where it ends up

A Claude apps gateway stands between the Claude Code CLI on developers' machines and the services an organization runs or chooses. Five kinds of data move through or out of it, and each has its own destination.

**Inference** means prompts and completions. They travel from the CLI to the gateway and on to an upstream, the model endpoint you configure. Whether Anthropic receives them depends on that choice. Anthropic processes requests sent to the Claude API, Claude Platform on AWS, Claude Models on Google Cloud (Anthropic managed), and Microsoft Foundry.

**Telemetry** consists of OpenTelemetry Protocol (OTLP) metrics, with logs and traces as an opt-in. The CLI sends it through the gateway to your collector. The **audit log** takes a shorter route, from the gateway's stderr to your log aggregator. The gateway never sends either of them to Anthropic.

**Identity** covers email, groups and `sub`. It starts at the identity provider (IdP), passes through the gateway, and arrives at the CLI, which stamps it on OTLP exports. Turning on `forward_user_identity` adds one more recipient: your proxy gets the developer's email and IdP subject as headers. The gateway never sends identity data to Anthropic.

**Managed settings** move from your gateway YAML to the CLI. This category has an indirect path to Anthropic. Claude Code sends some settings to the model, including permission rules, auto mode settings, and instructions in the `claudeMd` key. When your prompts reach Anthropic, those settings can reach Anthropic as well.